Where do an agent's built-in tools execute when Claude Managed Agents is used through Amazon Bedrock, in beta? They execute in a sandbox that you select session by session, so one session can use your AWS account while another uses your own machine. The built-in tools that run there are known as the agent toolset.